# Questions about `safeguards_storage` and `transcripts_storage`

These answers apply to Admin API requests that attach customer-owned storage (a bucket you own on Amazon S3 or Google Cloud Storage) to a Claude Platform workspace under Enterprise Frontier Safeguards, which is in beta. An attach request can name a bucket in `safeguards_storage` and in `transcripts_storage`.

**The bucket was refused in `transcripts_storage`. Did `safeguards_storage` go through?**
No. The request returns a 400 error, and a failed check changes nothing, so neither field takes effect.

**Can I attach the part that works while I sort out the rest?**
You can try. Whatever the reason for the refusal, you may send the same request with `transcripts_storage` removed. If Anthropic accepts it, the workspace gets `safeguards_storage` only.

**What if the shorter request is rejected too?**
A `transcripts_storage_required` response leaves two options. Switch to a bucket that can receive Transcripts and Safety Cases, or contact your Anthropic account team.

**Is every failed workspace request all-or-nothing?**
No. A response can say that some of the request's changes might have been saved and others not. Read the message it carries. When the message tells you to set `safeguards_storage` to `none` first, make that change, and then send the original request again. The resend doesn't repeat changes that were already saved.

**I can't find `safeguards_storage` in my SDK. What is it called?**
The Java and PHP SDKs spell it `safeguardsStorage`. The C# and Go SDKs spell it `SafeguardsStorage`.